**Q:** Claude Desktop won't let users resume sessions on one of our Linux SSH hosts and the on-screen message is vague. Is there a log that says why?

**A:** Yes, for Linux and macOS hosts. Open `main.log` in the logs directory on the device running Claude Desktop, and find the newest line containing:

```text
[SSH] Whether conversations on <host> may be resumed here:
```

On versions before Claude Desktop 18.19841.0, search for this text instead:

```text
[SSH] Whether Claude Code on <host> goes to Amazon Bedrock and is held to it:
```

Read the final word of that line, which is the result. `bound` means the host qualifies for resuming, and the other words describe what got in the way.